# Migration note: moving web fetch settings from the Messages API to Claude Managed Agents

A team that ports a research assistant from the Messages API to Claude Managed Agents needs to know where its web fetch restrictions go. Web fetch is the Claude tool that retrieves full content from specified webpages and PDFs. In the Messages API it is an entry in the request's `tools` array:

```json
{
  "type": "web_fetch_20250910",
  "name": "web_fetch",
  "allowed_domains": ["example.com", "docs.example.com"],
  "max_content_tokens": 100000
}
```

In Managed Agents, web fetch is on by default as part of the agent toolset, and settings go on that toolset's `web_fetch` entry.

**Domain lists carry over.** `allowed_domains` names the only domains Claude may fetch from, and `blocked_domains` names domains it must never fetch from. Both fields are set on the `web_fetch` entry. The two parameters can't be combined, so choose either an allow list or a block list.

**The content cap carries over.** The toolset's `web_fetch` entry accepts `max_content_tokens` as well. This parameter caps the fetched content placed in the context, and the tool cuts off whatever exceeds the cap, which keeps token usage down on long documents. Two limits on the parameter affect budgeting. The cap is approximate, so actual input tokens may differ by a small amount. It also covers text only: binary content such as a PDF is not shortened by it.

**Some settings don't carry over.** The Managed Agents version of web fetch comes without `max_uses`, `citations` or `cache_control`, so any part of the application that depends on those needs a review before the move.